**What's the exact `kubectl` sequence for swapping in a new connect token on a Helm-installed Claude Enterprise MCP tunnel while correcting a wrong ID?**

First note the existing Secret name held in `tunnel.connectTokenSecret`. Next, create a fresh Secret whose name carries a timestamp, pasting the token at the prompt:

```bash
(
  printf 'Connect token: '; read -rs TOKEN; echo
  [ -n "$TOKEN" ] && printf %s "$TOKEN" |
    kubectl -n mcp-tunnel create secret generic "tunnel-connect-$(date +%Y%m%d%H%M)" \
      --from-file=connect-token=/dev/stdin
)
```

`kubectl` prints the name of the Secret it created. Copy that name into `tunnel.connectTokenSecret`. If your install has a name other than `mcp-tunnel`, substitute it in the command. You need this only when the install's connect token isn't already on the correct tunnel's page, and the new token comes from an Owner on that page.